# From draft to approved brief in the content-strategy skill

Anthropic's Small Business plugin, kept in the GitHub repository anthropics/knowledge-work-plugins, includes a skill called content-strategy. It analyzes a business's sales data and produces a 30-day content brief: ranked recommendations on what to push, what to hold and what offers to consider. The output is strategic only, with no calendar and no creative assets, so the last workflow step is about getting the owner's agreement before other skills build on the brief.

That last step is Step 6, owner approval and iteration. The skill tells Claude to present the brief and put three questions to the owner:

- "Does this match your gut?"
- "Anything to adjust?"
- "Ready to feed this to social-content-engine for asset generation?"

If changes are needed, Claude is to iterate. Once the owner approves, it is to return the final brief as structured JSON that downstream tools can use. When the brief is delivered as a visual artifact, which is an HTML page, this JSON travels with it unchanged. The skill treats the JSON as an input to other skills and not as a second deliverable for the owner.

With approval given, the skill names "make the content" as the natural next step. That phrase leads to `social-content-engine`, which turns the brief into the standing calendar and the posts. Two other options sit nearby: "run this brief" (`canva-creator`) does a one-shot campaign build from this exact brief, and "is my marketing working" (`growth-pulse`) checks whether last month's push paid off. Claude is told to offer no more than three next steps and to leave out any offer that the owner has already declined in the session.